A logistics company connects its internal shipment tracker to Claude Enterprise through an MCP tunnel. During installation, the setup component fails with the credential it was given, and the engineer wonders whether to rebuild everything.

The documented repair is to run setup with a new token. It applies when the setup token, which setup needs for tasks such as adding its certificate authority (CA) to the tunnel, is missing or is the one setup failed with. The order is:

1. Get a setup token from an Owner.
2. Store it, on Helm only. Docker Compose prompts for the token.
3. Run setup.
4. Revoke the token once setup passes.

For a research preview tunnel, these steps apply only on release 3.0.0 or later.